**Q: Can I switch off improvised agents first and add my approved list in a later update? Claude Managed Agents.**

Not in that order if the list is still empty. Setting `"inline_agents": {"type": "disabled"}` under `subagents`, `workflows` or both restricts that setting to its listed agents, so its `predefined_agents` list must hold at least one. An empty list fails the request with a 400 error. For updates, the server validates the settings as they stand afterward, so send both together or fill the list first:

```json
"subagents": {
  "type": "enabled",
  "inline_agents": { "type": "disabled" },
  "predefined_agents": ["agent_01J8XkN5uT3vHpLqRfWdY2", { "type": "self" }]
}
```

This sits in a `multiagent` block of type `multiagent_20261001` (beta, unavailable on Amazon Bedrock).